In her first week, a marketing analyst is asked for a report on "active customers." She doesn't know which dataset holds the numbers or how the company defines the phrase, and she would like to ask in ordinary words.

Collibra's MCP server, offered as a plugin in the Claude marketplace, is described as handling this kind of search. It connects AI assistants to an organization's enterprise data intelligence platform, and its listing says that users can discover and search data assets and business glossary terms using natural language. Her question has two halves, and the tool list has a discovery tool named for each. `discover_data_assets` matches the search for the dataset. `discover_business_glossary` matches the search of the business glossary, the company's collection of business terms, where a phrase such as "active customers" would be looked up.